**Q: I always assumed you just pass every tool definition in the request and Claude sorts it out. Is there any real downside once the list gets long?**

There are several. Providing all tool definitions upfront consumes the context window (the text Claude can consider in one request), increases latency, and raises costs. It also makes it harder to find the right tool among so many candidates. The Claude Cookbook recipe "Tool search with embeddings", a Python notebook that uses `claude-sonnet-5-5`, says the problem appears quickly in applications with dozens of specialized tools and that the approach becomes impractical beyond about 100 tools. For libraries of that size, the recipe replaces the full list with a single `tool_search` tool that returns relevant tools on demand.